**If we fine-tune a vendor's AI system on our own data, does ai-inventory still see us as only a deployer?**

Possibly not. The ai-inventory skill in Anthropic's claude-for-legal repository (ai-governance-legal plugin) has a dual-role flag for this situation. It warns that a user who substantially modifies a vendor system may become a provider of the modified system under the EU AI Act, even after starting as a deployer. Its examples are fine-tuning on your own data, changing the intended purpose and rebranding. Claude is told to call this out whenever you describe any modification beyond configuration, and the flag carries this tag:

```
[verify against current AI Act text — Article 25, provider obligations and substantial modification]
```